The quote-build skill of Claude for Manufacturing limits how prior sales may be shown while a required rate, such as labor, burden or margin, is unset. Earlier sales are listed as history only, with one order on each line. Claude never extends them by the quantity the customer has requested, and it never places them under the heading "unit price."